**Parent and children of Anthropic SDK tool spans**

An SDK tool span, such as `anthropic.custom_tool_use <tool>` or `anthropic.mcp_tool_use <tool>` emitted by the Anthropic SDK, takes as its parent the OpenTelemetry span that is current in the application at the moment the tool starts. In the Messages tool runner, that is the `anthropic.messages.tool_runner` span. With no current span, the tool span has no parent. Any spans that the tool's code starts become its children.